An event-booking bot has to decide, for each streamed reply, whether Claude has asked it to run a tool. Its developer reads the reason for stopping from the very first event and always finds it blank.

In a Claude Messages API stream, the opening `message_start` event has `stop_reason` set to `null`. The value comes near the end, in the `message_delta` event. When the response ends with a tool call, that event reports `"stop_reason": "tool_use"` together with `usage.output_tokens`, and `message_stop` follows:

```sse
event: message_delta
data: {"type":"message_delta","delta":{"stop_reason":"tool_use","stop_sequence":null},"usage":{"output_tokens":89}}

event: message_stop
data: {"type":"message_stop"}
```

The bot should read `delta.stop_reason` from `message_delta` and run tool calls only when it equals `tool_use`. It can log the output token count, 89 in this example, from the same event.